Giving a Claude API workspace its own input-token limit does not replace the limit that the organization has, because the two operate side by side. The beta workspace rate limits reference states this for both of two rate limiter types: `input_tokens_per_minute_cache_aware`, which leaves cache reads uncounted, and `input_tokens_per_minute`, which includes them in its count.